**When an existing, logged-in user connects Claude to their account, do I still match on email like at sign-up? And what do I clean up afterward?**

Skip the email lookup in this flow of Sign in with Claude (beta). You saved the account's ID when the user submitted the form and confirmed it before the code exchange, so store the ID token's `sub` claim, the person's identifier for your app, on that account. One case stops the link: if a different account already holds that `sub`, show an error.

Whichever outcome occurs, delete the four values you saved on the server for this attempt: the account ID, `state`, `nonce`, and the code verifier. Removing them keeps anyone from reusing them.